Deleting a Salesforce record is not possible through the `crm-autopilot` skill in Anthropic's small-business plugin. The skill can read records and make a write that the owner has approved, but there is no delete operation for it to call. Its Salesforce reference file adds that the skill never wanted such an operation. The connector that carries all of this Salesforce traffic, and through which no delete is available, is the Headless 360 server.